According to its Claude marketplace listing, the Specter plugin uses network tracking for two purposes. It shows a team's connections to the people behind a business, and it finds warm introduction paths. Specter is listed under "Company discovery & research," and this feature sits alongside its research on companies, founders and investors, which users carry out directly in Claude.